**Q: The broker doesn't support our GCC High tenant, so I figured I'd change Microsoft Foundry in Claude Desktop on 3P to browser or device-code sign-in. That should reach the `.us` host?**

It won't. GCC High and DoD tenants sign in at `login.microsoftonline.us`, but for the Microsoft Foundry inference provider, Claude Desktop's device-code and browser flows go to `login.microsoftonline.com`. That is the same host the app uses with the OS identity broker, the operating system's built-in Microsoft sign-in component. Picking another flow in `inferenceFoundryAuthFlow` therefore leaves the host unchanged.

You may be thinking of gateway, Amazon Bedrock, and Workforce Identity sign-in. Those can use the system browser with an `issuer` of `https://login.microsoftonline.us/TENANT_ID/v2.0`.